An open-source maintainer, Aiko, leaves an old desktop computer running all weekend only so that a recurring check of her project keeps happening. She would like to switch the machine off.

Claude Code cloud scheduled tasks fit her case. They run in the cloud, which is Anthropic-managed by default. They need neither her machine on nor an open session, and they persist across restarts.

Several properties shape how she sets one up. A cloud task has no access to local files, because it works from a fresh clone, so edits that exist only on her disk are invisible to it. For MCP servers, it uses connectors that she configures per task. Permission prompts are handled by auto mode by default. The minimum interval is 1 hour, so an hourly check is possible and a check every ten minutes is not.